**Q: On a Linux laptop I added `sshHostProgramsPreinstalled` at the top of `/etc/claude-desktop/managed-settings.json`, and Claude Desktop lost its connection settings. Why?**

Check the file for a `$schemaVersion` key, which marks a JSON export from Claude Desktop's in-app configuration window. In an export, a top-level key makes Claude Desktop ignore every nested setting, the connection included. Add each key at its nested place, inside the existing object if there is one:

* `codeSurface.sshHostProgramsPreinstalled`, for preinstalled SSH host programs
* `autoUpdate.disabled`, for `disableAutoUpdates`
* `workspace.claudeCodeProcessWrapperEnabled`, for hosts with a corporate launcher

The first key nests like this:

```json
"codeSurface": {
  "sshHostProgramsPreinstalled": true
}
```

Remove the top-level copy of the key.